# Worked example: from configuration to stored token with Sentry in Claude Desktop

An administrator wants Claude Desktop users to reach Sentry's MCP server as a managed server.

**Step 1: configure.** On the **Connectors** page of the Enterprise Admin Console, she picks **Add → Blank**, the **Streamable HTTP** transport, the URL `https://mcp.sentry.dev/mcp`, and **Auto-register (dynamic client registration)** for **OAuth**. Sentry needs no registration from her. Linear (`https://mcp.linear.app/mcp`) and Notion (`https://mcp.notion.com/mcp`) take the same settings. In an MDM or bootstrap configuration, she would request automatic registration on the `managedMcpServers` entry with:

```json
"oauth": true
```

An `http` or `sse` entry lacking `oauth`, `headersHelper` and an `Authorization` header is handled the same way when its server asks for authentication.

**Step 2: discovery.** For any managed server, Claude Desktop reads protected-resource metadata from the `WWW-Authenticate` header's `resource_metadata` URL or from `/.well-known/oauth-protected-resource`. The `resource` there, sent as the OAuth `resource` parameter, must be the server URL or a same-origin parent path, and the authorization server must be listed first. Where a server publishes none, Claude Desktop searches the MCP server's origin for authorization server metadata.

**Step 3: registration and sign-in.** Claude Desktop registers a public client with one redirect URI, normally `http://127.0.0.1:53280/callback`. Browser sign-in uses PKCE (`S256`) and a `state` value, and the loopback listener shuts once it completes or fails.

**Step 4: storage.** The token is encrypted on the device with the operating system's secure storage and refreshed in the background before expiry. It stays in memory only, forcing a new sign-in at each start, on Linux without an unlocked keyring (20.10192.0 or later), and on a Mac with an unopenable keychain or Windows without available secure storage (20.12914.0 or later).